# Before and After: Processing CARM Feedback at Prosper Global

Prosper Global is a global humanitarian organization whose Community Accountability Reporting Mechanism (CARM) gathers community questions, suggestions, and complaints. The table compares manual handling of those reports with the Claude-assisted flow the organization was piloting when its Claude for Nonprofits case study appeared.

| Task | Before Claude | In the CARM test flow |
|---|---|---|
| Translation | Done by staff, with local dialects hard to translate and respond to | Claude translates into clear English after direct identifiers and the most sensitive content are screened and redacted |
| Theme | A person read each report and chose one | Claude tags the theme |
| Severity grade | A person graded it, and two people could differ on the same case | Claude proposes a grade on a six-level matrix with a short rationale, and a staff member confirms or adjusts it |
| Feedback analysis | Up to a week | About an hour |
| Producing a report | 8 hours | 30 minutes |

The time figures in the last two rows are those reported by CARM team members in pilot testing. Under the manual process, staff also transcribed every report and routed it for action, and teams received more feedback than they could handle quickly. In the pilot, the work runs through the Claude Enterprise interface, with grading guidance loaded as shared project knowledge.

CARM's figures sit alongside broader results from Prosper Global's Claude pilot. Its midline survey, covering 42 users across 13 teams, found an average time reduction of 88% across tracked tasks, and the organization reported more than 540 hours saved in a single month across 29 tracked tasks.